**The report still comes from the old agent**

A logistics dashboard gets its shipment reports from a deployed agent. The developer improved the agent's prompt and applied the change with Terraform, yet the reports read the same as before.

The likely cause is in the `anthropic_beta_deployment` resource of the Anthropic Terraform provider. Its `agent` argument names the agent and, optionally, a version. Each change to an agent publishes a new version, and a deployment with no `version` remains on the one it already has.

To have the deployment follow the agent, reference the agent resource's `version` attribute:

```hcl
agent = {
  agent = {
    id      = anthropic_beta_agent.reporter.id
    version = anthropic_beta_agent.reporter.version
  }
}
```

Written like this, an apply that changes the `reporter` agent moves the deployment to the new version too. Omitting `version` suits a deployment that should stay put while the agent evolves.